A research technician drafting her first abstract wants readers to see her software as a tool, but a sentence announcing that outright feels out of place. According to the Optimization Function Selection skill in Anthropic's bio-research plugin, a paper's abstract should state its evaluation framework (basic science, technology or application) implicitly, through word choice. Basic science abstracts use "reveals," "demonstrates" and "shows that." Technology abstracts use "enables," "provides" and "makes it possible to." Application abstracts use "solves," "addresses" and "improves." Because her project is a technology, she would write that it "enables" or "makes it possible to" do something rather than that it "reveals" something. The skill warns that reviewers can judge a tool by basic science metrics, and it lists "Your words should signal your framework" among its key principles.